One lookup at a time is how a genealogy agent on Claude Opus 5.6 has been working through census and parish records. The developer wants a nudge toward batching lookups, placed in front of the model after each round of results.

A per-turn reminder in a tool loop is the main use of turn-scoped system messages in the Claude Messages API. These are `role: "system"` messages that the model receives only until another user message follows. Whenever the model should see the reminder, the app appends it after the `user` message that carries the `tool_result` blocks:

```json
{
  "role": "system",
  "clear_at": "next_user_message",
  "content": "Request independent record lookups in one turn."
}
```

Earlier copies stay in place. The beta needs the `mid-conversation-system-clear-at-2026-08-21` header and follows the availability of mid-conversation system messages. Claude Sonnet 5.5 might ignore a reminder sent after every tool result, so it should get fewer.